**Controlling which version of a listed agent runs**

To fix the exact version of a helper in Claude Managed Agents (beta), state the version alongside the ID. Leave it out and the reference is still pinned: it resolves to whatever is latest when you create the agent holding the list, or when an update sends that list. Writing only the ID string behaves like the versionless object. These are the ID-based entry forms of `predefined_agents`, part of the `multiagent_20261001` type that Amazon Bedrock lacks:

```json
"predefined_agents": [
  "agent_01J8XkN5uT3vHpLqRfWdY2",
  { "type": "agent", "id": "agent_01Lm4cV8yQ2tNs7XbKdR5h", "version": 2 }
]
```